`/domino-experiment-setup` is a command from the Domino Data Lab plugin in the Claude marketplace. It sets up MLflow experiment tracking for traditional ML (machine learning). The listing names two things that it configures: unique experiment names and auto-logging. GenAI tracing for agents and LLM applications is handled by a different command in the plugin, `/domino-trace-setup`.

```
/domino-experiment-setup
```